**Q: I don't see anything related to MCP in Claude for Desktop. Is my installation missing the feature?**

Check your configuration first. The Model Context Protocol (MCP) UI elements only show up in Claude for Desktop if at least one server is properly configured. Servers are added under the `mcpServers` key of the app's configuration file, `claude_desktop_config.json`, which you create if it doesn't exist. A single compiled Go server named "weather" looks like this on macOS or Linux:

```json
{
  "mcpServers": {
    "weather": {
      "command": "/ABSOLUTE/PATH/TO/PARENT/FOLDER/weather/weather"
    }
  }
}
```

Replace the placeholder with the absolute path to your binary, save the file, and restart Claude for Desktop. Also make sure the app is updated to the latest version.